A founder should know three numbers well enough to defend them before leaving the Launch stage: customer acquisition cost (CAC), lifetime value (LTV) and payback period. Together they show understood unit economics for the specific channels through which users are acquired predictably, which goes beyond keeping existing users. Anthropic's "The Founder's Playbook: Building an AI-Native Startup" calls this exit criterion growth that is "repeatable and channel-driven."